**Fallback state, defined**

Fallback state is the client-side counterpart of sticky routing. On Claude Platform, client-side fallback uses it for one purpose described here: after the requested Claude model refuses and a second model answers, the conversation's later turns are kept on that second model. If a request to Claude Opus 5.5 was declined and Claude Opus 4.8 supplied the reply, fallback state is why the following messages continue on Claude Opus 4.8. Sticky routing does the equivalent work for server-side fallback only.